An operations engineer at a furniture shop is wiring Claude into a low-code automation tool to draft replies to delivery questions. The tool gives her a generic web request form with a URL box and an empty table of headers, and she needs to know what to type.

A raw HTTP request to the Claude Messages API goes to `https://api.anthropic.com/v1/messages` and carries three headers. The first is `Content-Type: application/json`, which matches the JSON body. The second is `x-api-key`, which holds her API key. The third is `anthropic-version: 2026-10-21`. In cURL, with the key stored in the environment variable `ANTHROPIC_API_KEY`, the request looks like this:

```bash
curl https://api.anthropic.com/v1/messages \
  -H "Content-Type: application/json" \
  -H "x-api-key: $ANTHROPIC_API_KEY" \
  -H "anthropic-version: 2026-10-21" \
  -d '{"model":"claude-opus-5-6","max_tokens":16000,"messages":[{"role":"user","content":"Hello"}]}'
```

She copies the URL and the three header rows into the form, with her actual key as the `x-api-key` value.